Deleting a transcript is what ends its retention in Claude Managed Agents, the beta agent feature of Claude Platform. Until you take that step the transcript persists, since a session is a stateful resource. As for zero data retention (ZDR), Managed Agents is classified as not eligible, with a single carve-out for self-hosted Managed Agents running under Legacy ZDR.